Three engineers at a logistics startup keep a small Slack group DM for on-call handoffs. They add Claude and ask it to open a pull request fixing a flaky test. Afterward, one of them wonders whose name will end up on the change, since she was the one who typed the request.

Claude Tag, which is Claude working inside Slack, doesn't act as her or as anyone else in the conversation. In a group DM that includes Claude, it acts with its own service accounts, exactly as it does in Slack channels. An organization Owner provisions that identity, which consists of the Claude app in Slack, the Claude GitHub App on GitHub, and a service account in every other connected tool. The pull request therefore shows the Claude GitHub App as its author, and replies in the conversation come from the Claude app.